A QuickDesign user who works in the CLI or on the web has regular JWTs for those surfaces, and the tokens used by QuickDesign's MCP connector are separate from them. The privacy notes in the QuickDesign skill describe how the two kinds differ: tokens that come out of the MCP OAuth flow, for example when claude.ai is connected, are scoped to `aud: 'mcp'`.